**Seeing which service accounts are in a workspace**

To find out which service accounts are members of a given workspace, send the Claude API a GET request on that workspace's `service_accounts` path. Admin API keys will not work here, so the caller needs an OAuth access token with the `org:admin` scope.

```
GET /v1/organizations/workspaces/{workspace_id}/service_accounts
```

The placeholder `{workspace_id}` stands for the workspace being examined. This operation is named List Service Account Workspace Members.